While reviewing a pull request, a team lead sees a request that seems to mention a workspace twice, once in the URL and once in a header. She wonders whether the author made a copy-and-paste slip, since the team's other scripts have no such line.

The line follows the Update Workspace example for Claude Platform on AWS. That example sends the header `anthropic-workspace-id: $ANTHROPIC_AWS_WORKSPACE_ID` in addition to the `$WORKSPACE_ID` in the URL path, using two separate variables:

```bash
curl https://aws-external-anthropic.$AWS_REGION.api.aws/v1/organizations/workspaces/$WORKSPACE_ID \
    -H 'Content-Type: application/json' \
    -H 'anthropic-version: 2026-10-21' \
    --aws-sigv4 "aws:amz:$AWS_REGION:aws-external-anthropic" \
    --user "$AWS_ACCESS_KEY_ID:$AWS_SECRET_ACCESS_KEY" \
    -H "x-amz-security-token: $AWS_SESSION_TOKEN" \
    -H "anthropic-workspace-id: $ANTHROPIC_AWS_WORKSPACE_ID" \
    -d '{"display_color": "#6C5BB9"}'
```

The Update Workspace examples for `api.anthropic.com` and for Google Cloud (Anthropic managed) do not include this header, so scripts modeled on those two examples will lack it. She can approve the AWS version with the header in place.